Even a Zoom Video SDK for Linux bot that ignores sharing, file transfer, network status and annotation has to override their callbacks, using `{}` where unused. The Zoom plugin's video-sdk/linux skill names `onUserShareStatusChanged`, `onShareContentChanged`, `onFailedToStartShare` and `onShareSettingChanged` for sharing, and `onSendFileStatus` and `onReceiveFileStatus` for files. It also requires `onAudioLevelChanged`, `onSpokenLanguageChanged`, `onChatPrivilegeChanged` and `onSpotlightVideoChanged`, with many others for live stream, subsession and broadcast. As callbacks are added and removed across versions, `zoom_video_sdk_delegate_interface.h` holds the full current list for `IZoomVideoSDKDelegate`.

```cpp
virtual void onAudioLevelChanged(unsigned int, bool, IZoomVideoSDKUser*) override {}
virtual void onSpokenLanguageChanged(ILiveTranscriptionLanguage*) override {}
virtual void onChatPrivilegeChanged(IZoomVideoSDKChatHelper*, ZoomVideoSDKChatPrivilegeType) override {}
virtual void onSpotlightVideoChanged(IZoomVideoSDKVideoHelper*, IVideoSDKVector<IZoomVideoSDKUser*>*) override {}
```